**How to step down to a cheaper Claude model tier**

This procedure lowers Claude API cost by moving one notch at a time and checking each move against your eval. Effort is the setting that trades cost for intelligence within one model.

1. Sweep effort on the model you run today. Continue to the next step only if `low` passes the eval.
2. Pick the model exactly one tier below.
3. Confirm which parameters and effort levels that tier accepts. Include the `thinking` configuration your code currently sends, because the target model may reject it.
4. Reset effort to the new tier's own default. Avoid carrying over a hardcoded level, since both the default and the supported range differ between models. If the tier has no `effort` support, evaluate it at its single default and nothing else.
5. Sweep downward again from that default, running the eval at each level.
6. Repeat from step 2 while results keep passing. Once no cheaper tier exists, the lever is exhausted, and the honest report says so.

When you read eval results at each notch, look at the hardest tenth of the workload. Typical tasks make all models look alike and flatter the cheapest one, while the tasks the cheap model fails decide the bill.

Roll out the chosen model at conversation boundaries. Changing models partway through a conversation cold-starts the prompt cache. Where the new model cannot read the thinking blocks that the old model produced, the conversation also carries on without that reasoning. Let existing conversations finish on their original model and start new ones on the cheaper tier.